The eval report for a Claude-based classifier should give each cell of the confusion matrix (the breakdown of predicted labels against true labels) its own column. Laid out this way, the report makes a tradeoff between variants visible, such as one version gaining precision while giving up recall. The app's owner can then decide which side of that tradeoff they care about, a decision that a single score would keep out of sight.